**Q: I'm a first-year analyst trying the strip profile skill in Anthropic's investment-banking plugin. If I just give it a company name, it starts researching straight away, right?**

No. The fsi-strip-profile skill, in the anthropics/financial-services repository, lays out a three-step workflow: clarify requirements, research and plan, then create slides one by one. Research is the second step. In the first, the skill tells Claude to ask you two things: whether you want a single-slide profile or a multi-slide one (3-4 slides), and whether there are specific focus areas or topics to emphasize. Claude is instructed to move on to research only after you confirm, so have your answers on length and emphasis ready.